In the Claude for M365 add-in, `otlp_resource_attributes` takes a single string of `key=value` pairs separated by commas, and each pair becomes an attribute on the OpenTelemetry resource of the spans and log records sent to your collector:

```text
enduser.id=alice@example.com,team.name=platform
```

No value may contain a comma. A pair whose key or value is empty is ignored. When one of your keys matches an attribute that the add-in sets itself, such as `service.name`, your value wins. The key is ignored altogether for users who sign in with a Claude account.